**Our Claude API outputs are marketing drafts that nobody can score. How would I compare effort levels?**

Run the effort sweep in cost-only mode. It uses the same matrix of configurations as a normal sweep, minus the pass-rate column. For each task, the report lays out the output at every effort setting side by side, which gives a person what they need to judge quality directly. Label the report as cost-only so no one mistakes it for a graded run, and don't invent a grader to fill the empty column. Effort is still a tradeoff lever, so without an outcome check the change itself stays an unapplied proposal.